`./scripts/edit-issue-labels.sh` is the script Claude is told to use for applying labels in the Claude Code Action issue triage example. After analyzing a new GitHub issue, Claude passes each chosen label with its own `--add-label` flag. The command in the prompt takes no issue number, because the number is read automatically from the workflow event.

```bash
./scripts/edit-issue-labels.sh --add-label "label1" --add-label "label2"
```